**How to plan and verify parallel tool use when moving a Claude agent between platforms**

An agent that relies on Claude requesting several tools per response (parallel tool use) needs three steps when it moves to a new host.

**1. Look up support.** Through the Messages API, every model supports parallel tool use on Microsoft Foundry, Amazon Bedrock, Amazon Bedrock (bedrock-runtime) and Claude Models on Google Cloud (Google managed). The same is true on the Claude API, Claude Platform on AWS and Claude Models on Google Cloud (Anthropic managed), and these three also offer it in Managed Agents for all models, with beta status.

**2. Decide who writes the loop.** You can code the cycle of calls and results yourself, or use the SDK's tool runner, an abstraction that manages the agentic loop, wraps errors and provides type safety automatically.

**3. Measure a trial run.** In Python, store the Message objects from `client.messages.create` in `messages`, then count `tool_use` blocks only in responses that have one or more:

```python
tool_call_messages = [
    msg for msg in messages if any(block.type == "tool_use" for block in msg.content)
]
total_tool_calls = sum(
    len([block for block in msg.content if block.type == "tool_use"])
    for msg in tool_call_messages
)
avg_tools_per_message = (
    total_tool_calls / len(tool_call_messages) if tool_call_messages else 0.0
)
```

The conditional returns 0.0 for an empty list instead of dividing by zero. Look for `avg_tools_per_message` greater than 1.0, which is the expected result when Claude is making parallel calls.